**Q: I can create RBAC groups from Go, so I expected to create roles the same way. Where's `RBACRoles.New`?**

The Anthropic Go SDK doesn't have one. The beta service `client.Beta.Organization.RBACRoles`, for RBAC (role-based access control) roles, offers `Get` and `List` but no create, update or delete method, unlike `RBACGroups`, which has `New`, `Update` and `Delete`. `Get` takes a role ID string, calls GET /v1/organizations/rbac_roles/{rbac_role_id} and returns `*anthropic.BetaRBACRole`. `List` takes an `anthropic.BetaOrganizationRBACRoleListParams` query, calls GET /v1/organizations/rbac_roles and returns `*pagination.PageCursor[anthropic.BetaRBACRole]`.

```go
role, err := client.Beta.Organization.RBACRoles.Get(ctx, rbacRoleID)

var query anthropic.BetaOrganizationRBACRoleListParams
page, err := client.Beta.Organization.RBACRoles.List(ctx, query)
```